The standard Claude API error shape applies to failures of the Admin API member sign-out, `POST /v1/organizations/users/{user_id}/sign_out` (beta, Claude Enterprise). The body has a top-level `type` of `error`, an `error` object, and a `request_id`. Inside `error` are a `type`, a `message`, and `details`, and the specific code sits at `error.details.error_code`:

```json
{
  "type": "error",
  "error": {
    "type": "invalid_request_error",
    "message": "...",
    "details": {
      "error_code": "cannot_sign_out_primary_owner"
    }
  },
  "request_id": "req_018EeWyXxfu5pfWkrYcMdjWG"
}
```